`error.details` is the object to inspect when the Claude Admin API's IP allowlist endpoints (beta) refuse a write. Its `error_code` field names the problem, and helper fields sit next to it. With 400 `ip_allowlist_would_lock_out`, the allowlist is on and the new list omits your address, so add a range that covers `current_ip`. With 400 `ip_allowlist_duplicate_range`, keep a single entry for the network in `ip_range`. With 400 `ip_allowlist_range_too_broad`, split the range in `ip_range` into narrower ones.